**Code review: the hybrid search evaluator in the Claude Cookbook contextual retrieval guide (Python)**

The Claude Cookbook guide "Enhancing RAG with contextual retrieval" (published September 13, 2024) measures hybrid search with a Python function called `evaluate_db_advanced`. Hybrid search there means contextual embeddings combined with Elasticsearch BM25 keyword search, fused by a helper named `retrieve_advanced`. Three parts of the evaluator deserve a close look.

*Warm-up.* Before any measurement, the first 10 evaluation queries go through the retriever and the output is thrown away:

```python
warm_up_queries = original_data[:10]
for query_item in warm_up_queries:
    _ = retrieve_advanced(query_item["query"], db, es_bm25, k_values[0])
```

Scoring starts only after this loop, once for each entry in `k_values`, which defaults to `[5, 10, 20]`.

*Scoring.* A golden chunk is a chunk that the evaluation set marks as the right answer to a query. A retrieved chunk counts as a hit only when its stripped `original_content` is exactly equal to the stripped golden text:

```python
retrieved_content = doc["chunk"]["original_content"].strip()
if retrieved_content == golden_content:
    chunks_found += 1
    break
```

Each query earns `chunks_found / len(golden_contents)`. Pass@k is the sum of those scores divided by the total number of queries, multiplied by 100.

*Cleanup.* The Elasticsearch index `contextual_bm25_index` is removed in a `finally` block, so it is deleted whether the measurement loop finishes or raises an exception:

```python
finally:
    if es_bm25.es_client.indices.exists(index=es_bm25.index_name):
        es_bm25.es_client.indices.delete(index=es_bm25.index_name)
```

One limit is visible in the structure: the index is built by `create_elasticsearch_bm25_index(db)` before the `try` statement begins, so the `finally` block covers the warm-up and the scoring but not the indexing step.